# Briefing: the `pdf` skill in Anthropic's research-agent demo

Anthropic's GitHub repository anthropics/claude-agent-sdk-demos contains a multi-agent research demo, research-agent, which researches a topic and produces a PDF report. The demo includes a skill named `pdf`, stored at `research-agent/.claude/skills/pdf/SKILL.md`.

**What it says it is.** The skill describes itself as a "Comprehensive PDF manipulation toolkit for extracting text and tables, creating new PDFs, merging/splitting documents, and handling forms." It is meant for when Claude needs to fill in a PDF form or programmatically process, generate or analyze PDF documents at scale. Its license is proprietary, with the complete terms in LICENSE.txt.

**What the file covers.** SKILL.md handles essential operations through three Python libraries (pypdf, pdfplumber and reportlab) and command-line tools such as pdftotext and qpdf. Two companion files take the rest. Advanced features, JavaScript libraries and detailed examples are in reference.md. For filling out a form, Claude is told to read forms.md and follow its instructions.

**Reading a PDF.** The quick start uses pypdf to count pages and gather text:

```python
from pypdf import PdfReader, PdfWriter

reader = PdfReader("document.pdf")
print(f"Pages: {len(reader.pages)}")

text = ""
for page in reader.pages:
    text += page.extract_text()
```

**Writing a PDF.** For a multi-page document, the skill turns to Platypus, the `reportlab.platypus` module. A `SimpleDocTemplate("report.pdf", pagesize=letter)` defines the output file, and `getSampleStyleSheet()` supplies styles such as `'Title'`, `'Normal'` and `'Heading1'`. Content goes into a list called `story` as `Paragraph`, `Spacer` and `PageBreak` elements, and `doc.build(story)` produces the PDF.